`structured_output` is an output of the Claude Code Base Action (`anthropics/claude-code-base-action`): a JSON string containing structured output fields, produced when `--json-schema` is provided in the `claude_args` input. For typed automation output, the action's README recommends passing that flag and reading this output instead of parsing the full execution log found at `execution_file`. A later step refers to it by the id of the step that ran the action:

```
steps.<id>.outputs.structured_output
```